Wei is building an internal code-migration tool and wants the commands that Claude runs to be fenced in, with network limits decided in his Python code for each job.

The Python Agent SDK provides `SandboxSettings` for enabling command sandboxing and configuring network restrictions programmatically. It is a `TypedDict` declared with `total=False`, so Wei writes a dict containing only the keys he needs:

```python
class SandboxSettings(TypedDict, total=False):
    enabled: bool
    autoAllowBashIfSandboxed: bool
    excludedCommands: list[str]
    allowUnsandboxedCommands: bool
    network: SandboxNetworkConfig
    ignoreViolations: SandboxIgnoreViolations
    enableWeakerNestedSandbox: bool
```

His network rules belong under `network`, a `SandboxNetworkConfig` that defaults to `None`. The `ignoreViolations` key takes a `SandboxIgnoreViolations` that chooses which sandbox violations to ignore, and it also defaults to `None`. He passes the finished dict as `ClaudeAgentOptions(sandbox=...)`. The sandbox depends on platform support, and on Linux it also needs tools like `bubblewrap` and `socat`.